# Similar names, different BAA status across Claude products

Several features share a name across Claude Enterprise, Claude Code and the first-party Claude API, yet Anthropic's Business Associate Agreement (BAA) treats each surface on its own terms.

**Computer use.** On a HIPAA-ready API organization, Computer Use is an Eligible Service, alongside the Token Counting, Models, Org Management and Compliance APIs, under BAA versions accepted after 4/1/26. Claude Code Computer Use (beta) is not covered. It shares that status with the Claude Code Review, Security and Remote Control betas, with Claude Code in the Claude mobile app, and with Claude Code cloud sessions, however they are started (the web, Claude Desktop or `claude --cloud`).

**Code execution.** In Claude Enterprise chat, file creation and code execution is eligible, apart from network access and external sites. The API's Code Execution feature is not covered, and HIPAA-ready API users cannot access it. The same holds for the Batch API, Web Fetch, the Files API (beta) and the Skills API (beta).

**Web search.** Here the surfaces agree. Web search is an eligible Claude Enterprise chat feature, as are Chat, Voice and Research. It is also one of six covered features of the Messages API, itself an Eligible Service. The other five are the bash tool, the text editor tool, memory, structured outputs and prompt caching, all under BAA versions accepted after 4/1/26. Unlisted Messages API features are not covered.